**Q: What does Prospect intake produce?**

A: Prospect intake is a skill in Anthropic's Claude for Financial Advisors plugin, where each skill supports a specific moment in an advisor's day. It takes what a prospect shares and organizes it into three outputs: a summary, an analyst handoff and a what-to-expect memo. The aim is that the first meeting starts with the basics already in place. As with the plugin's other skills, a firm can adopt Prospect intake as is or adapt it to its own workflows, service model and house style.